**A filter that removes the longest thinking block**

To save space, a Claude API client for Claude Fable 5.2 discards whichever thinking block is longest. When that happens to be the third of four, the fourth now follows the second, which wasn't its predecessor when Claude wrote it, and the request fails the prefix check. Had the filter cut from the start, cut from the end, or removed every block, this rule would have been met. Models with preserved thinking don't compare thinking blocks as content; they require the ones sent to form an unbroken run.